**Can Claude Code post in Slack when it finishes something?**

*It would be so handy if my teammates got a message once a task is done, or if Claude could answer in the thread where the request came up. Possible?*

Both are possible with slack-mcp. This Model Context Protocol (MCP) server allows Claude to post messages in Slack or reply to specific threads. An MCP server is a program that connects Claude Code to an outside service, and Claude Code has the matching MCP client built in. Register the server from the command line:

```bash
claude mcp add [server-name] [command-to-start-server]
```

Notifying a team when work is complete is the job a Slack server takes on in a multi-server development workflow.